**Q: Does the built-in browser in Claude Desktop's Code tab hold on to cookies when I quit the app? And how do I wipe what it has stored?**

Both controls are in the Browser pane's **⋯** menu. **Keep cookies** lets you choose whether the Browser keeps cookies after you quit Desktop. **Clear browsing data** clears the Browser's saved data.

One case ignores your cookie choice: in an SSH session, you lose the cookies whichever **Keep cookies** option you pick. If cookies disappear after you quit while working over SSH, changing that option won't preserve them.